**Quick one for Go: I ran `go get` on the Anthropic SDK. Where's the Claude Platform on AWS client hiding?**

It is in the `aws` subpackage of the SDK that `go get github.com/anthropics/anthropic-sdk-go/v2` installs. Import that subpackage under the alias `anthropicaws`:

```go
import anthropicaws "github.com/anthropics/anthropic-sdk-go/v2/aws"
```

Build the client by passing a context and a `ClientConfig`:

```go
anthropicaws.NewClient(ctx, anthropicaws.ClientConfig{})
```

An empty `ClientConfig{}` supplies no region or workspace ID, so those must be in the environment as `AWS_REGION` and `ANTHROPIC_AWS_WORKSPACE_ID`. Claude Platform on AWS requires both and has no default fallback for either. From there, use the client as you would the first-party Go client, with bare model IDs like `claude-opus-5-6` and no `anthropic.` prefix.